**Q: Could you walk me through what happens, in order, once I run the Brand Voice discovery command? I'd like to know when I get asked for input.**

After a brief orientation, the `/brand-voice:discover-brand` command in Tribe AI's Brand Voice plugin for Claude Cowork has Claude follow six steps from the discover-brand skill:

1. Check `.claude/brand-voice.local.md` for settings.
2. Validate platform coverage, stopping if no document platforms are connected and warning about gaps.
3. Briefly confirm scope with you: which platforms to search and whether to include transcripts.
4. Delegate to the discover-brand agent, which runs an autonomous 4-phase search.
5. Present the structured discovery report.
6. Offer next steps.

Claude asks for your input on scope at step 3, before the search, and offers you choices at step 6.